**Claude Code defaults and when they are enough**

Claude Code is designed so that a first plain prompt, typed into a fresh session, does the right thing in most cases with no setup from the user. The defaults stop being enough when a project carries knowledge, rules or constraints that Claude can't see from the code alone. Typical cases are a deploy process that lives in someone's head, a file that must never be read, a check that has to pass before anything counts as done, and a budget the work must stay under. A small amount of setup pays off there.